**"Generative AI fundamentals" lesson: learning goals**

"Generative AI fundamentals" is a lesson in Claude Academy's AI Fluency Framework Foundations course. It sets two goals for learners. By the end, they should be able to define generative AI and how it differs from other AI types. They should also be able to recognize the key characteristics and technological foundations of generative AI, meaning AI that creates new content.